Patent-search firms sometimes need exhaustive prior-art digests. One Java developer at such a firm runs them in bulk overnight and finds the longest digests stopping short. Her workaround is to request part one and part two separately and glue them together.

Claude's Message Batches API, which processes Messages API requests asynchronously at 50% of standard prices, has a beta for this. Calling `.addBeta("output-300k-2026-03-24")` raises the cap on `max_tokens`, the output-length limit of a request, to 300,000 for batches. In the Claude Java SDK the call goes on the outer `BatchCreateParams` builder, and the batch is sent through `client.beta().messages().batches()`.

She should check the model first. The beta applies only to supported models, and neither Claude Opus 5.6 nor Claude Sonnet 5.6 is one of them. A job using `claude-opus-5-6` would need a supported model to get the higher cap.